**The CA's creator decides how to rerun MCP tunnel setup**

If you created the certificate authority (CA) for a Claude Enterprise MCP tunnel yourself, rerunning setup takes no token. A CA created by the setup component requires running setup with a new token. After either path, start the certificate renewal once more, and expect a skip if setup already produced a new server certificate. This choice arises when the renewal log contains `setup did not finish the change to a new CA` or `run init first`.